**The list form of `fallbacks`: size and eligibility**

A `fallbacks` list tells server-side fallback (beta, Claude Messages API) exactly which models may take over a refused request. Entries are objects that name a model:

```python
fallbacks=[{"model": "claude-opus-5"}]
```

Two limits govern the list. It holds three models at most, and each one has to be a permitted fallback model of the model that the request asked for. This form suits a developer who has tested a particular model and wants that one to answer after a refusal.